industry-benchmark is a skill in the "[Retiring] Intuit QuickBooks" plugin on the Claude marketplace. It benchmarks the user's connected QuickBooks company against industry peers, using the user's QuickBooks financial data. Its description sets a condition: it is to be used only when the numbers come from the user's connected QuickBooks account. The plugin's connector stops working in January 2027.